**We have a parent organization, and I figured its Admin API key would be the most powerful one for tagging projects. Is that the right key?**

No. Project tags, a beta feature of the Claude Admin API, need an Admin API key from the organization that holds the projects. A key for a parent organization can make every request return a `404` error, including a request that lists your tag keys.

After you switch keys, a separate key problem can show up with another status. If the key lacks the scope that the request needs, the API returns a `403` error with no error code. So a `404` on everything can point to a key from the wrong organization, and a `403` without an error code points to a missing scope.